**Q: I just finished installing SPIRE Server and Agent. I assumed the OIDC discovery endpoint comes built in, so can I register it with Anthropic now?**

Not yet, because a default SPIRE install doesn't include it. The SPIRE OIDC Discovery Provider, the helper that publishes the discovery document and signing keys for your trust domain, has to be added as its own service alongside SPIRE Server.

Deploying it is only part of the requirement. In `discovery` mode, Anthropic's Workload Identity Federation (WIF) for the Claude API reads the discovery document from a public HTTPS URL, so the provider must also be publicly reachable over HTTPS. Deploy the provider, expose it that way, and then register its URL as a federation issuer.